**I've been treating `BetaContentBlock` and `BetaContentBlockParam` as the same list of types under two names. Is that safe?**

No, they are separate unions (types whose value can be any one of several listed types), and they differ in size. The Claude API's beta Messages reference declares them as follows:

```
BetaContentBlock = BetaTextBlock or BetaThinkingBlock or BetaRedactedThinkingBlock or 15 more
BetaContentBlockParam = BetaTextBlockParam or BetaImageBlockParam or BetaRequestDocumentBlock or 21 more
```

Adding the named types to the counts gives 18 members for `BetaContentBlock` and 24 for `BetaContentBlockParam`. The text types differ too: `BetaContentBlock` names `BetaTextBlock`, while `BetaContentBlockParam` names `BetaTextBlockParam`.